**Q: In the Zoom Windows Meeting SDK, manual closed captions are a host thing, correct? And where are the automatic ones covered?**

Correct: the zoom-meeting-sdk-windows skill describes manual closed captions as a host feature. The skill belongs to the partner-built Zoom plugin in Anthropic's knowledge-work-plugins repository, and it treats both kinds in its Captions & Transcription guide, `examples/captions-transcription.md`.

That guide is the skill's reference for live transcription in the Zoom Windows Meeting SDK. It covers automatic speech-to-text, multi-language translation, and the manual closed captions you asked about.